**Auto-assigning help desk tickets to the right team: which Claude guide?**

*I don't want a bot talking to customers. I want each ticket labeled and sent to billing, engineering, or whoever owns it.*

You want the ticket routing guide, one of the Claude Platform production use-case guides. It gives best practices for using Claude to classify customer support tickets and route them, and it addresses doing so at scale. Classifying is the labeling step you describe, and routing is sending the ticket to its owner.

Claude Platform also has a customer support agent guide, which sounds similar but covers something else: building context-aware chatbots for support interactions. Since you have ruled out a customer-facing bot, ticket routing is the match.